**Q: One of our engineers asked for a higher spend limit and nobody has decided yet. Before we answer, I'd love to see where their spending stands right now. Will fetching the request through the Claude API show that, or only a snapshot from when they asked?**

You get live figures. While a spend limit increase request has the status `pending`, the beta Get Spend Limit Increase Request endpoint (`GET /v1/organizations/spend_limit_increase_requests/{spend_limit_increase_request_id}`) includes a live `spend_summary` in its response. The summary describes the requester, at the period of the request; in Anthropic's example that period is `"daily"`. Among the summary's fields in the example are `amount`, `currency` and `period_to_date_spend`. The live summary is specified for `pending` requests, so check `status` before treating it as current.